A married couple runs a bicycle parts shop on Horoshop (Хорошоп). He ships the parcels, she looks after the product pages, and they want to know whether one chat tool can serve both halves of the work.

The Claude marketplace listing for the plugin Store Manager for Horoshop by MakeBox names areas on both sides. For his work, it covers orders, statuses, payments and tracking numbers (ТТН). For hers, it covers products, prices, discounts, sales and stock, along with price list import, catalog audit, and product descriptions with SEO in Ukrainian and Russian. Sales reports are on the list too, which interests them both. The listing also says that the seller approves every change, so an edit in any of these areas needs a yes from them.